**Calls that die when only the proxy restarts**

A brewery runs its Claude Enterprise MCP tunnel on one Docker Compose host, so that managers can ask Claude about batch records. Each time the developer edits a config file, she restarts just the `mcp-proxy` container, and managers report lookups failing midway.

Restarting the proxy alone can cut open calls. The procedure for Docker Compose is to make the edits in `config/` and then recreate the proxy and tunnel client containers together, from the install's deployment directory:

```bash
docker compose stop tunnel-client &&
  docker compose up -d --force-recreate mcp-proxy tunnel-client &&
  sleep 5 && docker compose logs mcp-proxy
```

The command stops `tunnel-client` first. A stopping tunnel client takes no new requests and allows open calls up to 60 seconds to end. Both containers are then recreated, and the proxy's log prints after five seconds. It should show `mcp-proxy listening`.